**Who controls the browser, and who checks the calls**

Anyone who wants Claude to operate a browser through the Anthropic Python SDK writes the driver and the URL rules, because only an abstract base class comes with the SDK's browser toolset (`browser_toolset_20260801`). A Chrome DevTools Protocol driver in anthropics/claude-quickstarts serves as an example. Three hooks let you check a call before it reaches the driver. Navigation addresses go to your `url_policy`, and uploads through `file_upload` go to your `file_policy`. After those policies, your `confirm` function is run for all calls, whatever the member.